**Two background jobs, one conversation**

A startup's lone backend developer, Sam, keeps several Claude Code jobs running unattended. He opens a stopped session's row in agent view and reads:

```text
This conversation is already open in another running Claude session — use that one, or close it and try again
```

He checks his terminal windows and finds no resumed conversation. That fits the message: this wording means another background session holds the conversation. Background sessions run without an interactive terminal of their own. Claude Code refuses to start a second process that would write to the same transcript.

Sam can use the background session that already has the conversation, or stop that session and then try opening the row again. If a `claude -p` run or a terminal had held the conversation, agent view would have said `Can't open — this session is running in another terminal`.